**Safety Cases on an EFS workspace**

Safety Cases are reviewed by the customer's own team on any workspace that uses Enterprise Frontier Safeguards (EFS, in beta), because Anthropic Human Review is always off with EFS. Like Transcripts, they aren't sealed, which lets that team read them. The Claude Console setting **Safety Case and Transcript storage** picks the bucket that receives them, and its Admin API equivalent is `transcripts_storage`. That bucket can be the Google Cloud Storage bucket already chosen under **Sealed Safety Data storage**, known in the API as `safeguards_storage`.